**My understanding is that Claude Code's dynamic workflows are also pitched for big migrations and for work where you can't afford a mistake. Accurate?**

That's accurate: Anthropic names both as use cases for dynamic workflows, where Claude coordinates many parallel subagents. For large migrations and modernization, it says Claude can handle framework swaps, API deprecations, and language ports spanning thousands of files, end-to-end. For critical work where a wrong answer carries a high cost, a workflow gives Claude independent attempts at the problem, plus adversarial agents that work to break the result before you see it.